A Zero Data Retention banner in the Claude Code admin settings, at claude.ai/admin-settings/claude-code, tells an Owner that Remote Control isn't available for the organization. Remote Control is the Claude Code feature for continuing a local session from claude.ai/code or the Claude mobile app. An Owner can't turn it on in this case. It is one of the causes to check when users see "Remote Control is disabled by your organization's policy".